Product descriptions, expense categorization, and fraud checks are typical non-promptable offerings on Claude Platform in which the end customer performs an action instead of describing a request. Non-promptable is one of two classes for offerings built on Claude, the other being promptable. With product descriptions, browsing a catalog shows descriptions written from the developer's product data. With expense categorization, submitting a transaction returns a category from the developer's list. With a fraud check, making a purchase returns "Approved" or "declined". The first two have fixed output, and the third has limited instructions and output.